**Turning usage logs into a starting number**

Having decided to give a grant-application drafting agent on the Claude API a token allowance, a nonprofit's developer types in a round figure. One small value is rejected outright, and a slightly larger one makes the agent seem unwilling to do the work.

Both symptoms are known behaviors of task budgets, the beta feature (not available on every current model) in which Claude sees a budget and paces itself. Budgets below the documented floor are rejected, and very tight ones can produce refusal-like behavior.

The better starting point comes from measurement. Run the workload with no budget, record token spend per task, and take the 99th percentile of that distribution as the first budget. From there, test up or down on the eval. Because the budget is advisory and steers without stopping the model, also confirm that runs stay within it.